**Migrating to a new site. Does Domain for Anything by WeInc preserve paths, and am I locked in afterward?**

Paths are preserved, and the setup can be changed or undone. WeInc's listing says that the Domain for Anything plugin for Claude can move an old domain to a new site, "keeping every path", a path being the part of a web address that comes after the domain name. Once a domain is set up, you can change where it points at any time, and you can also disconnect it at any time. The plugin's tools include `point_my_domain` and `disconnect_my_domain`.